**`SystemPromptFile` in the Python Agent SDK**

`SystemPromptFile` is the form of `system_prompt` in the Python Claude Agent SDK that loads a custom system prompt from a file. It is written `system_prompt={"type": "file", "path": "..."}`. Use it for a large prompt instead of passing the text as a string, because a string travels as one command-line argument and can exceed the OS argument-length limit.

```python
from claude_agent_sdk import ClaudeAgentOptions

options = ClaudeAgentOptions(
    system_prompt={"type": "file", "path": "prompts/agent.md"}
)
```